**Q: Users keep asking whether clicking "approve" on our Claude login could cost them money. What can support truthfully say?**

Support can say no. With signing in with Claude, currently a Beta Service, approving the request shares an account identifier and, when requested, an email address and name. The approval gives your app no ability to bill the user, and no ability to use Claude on their behalf.

Payment belongs to a different feature called Linked billing, which lets customers pay for the Claude usage in your product. The two are separate, so adding Claude as a login option doesn't bring Linked billing with it. If you later want customers to fund their usage, Linked billing is the feature to adopt.